At a property management firm, a developer's lease-renewal agent runs several independent checks: payment history, repair tickets, notice dates. Her first draft pastes the firm's long policy handbook into every request, including the ones that only pull a date.

The better design on the Claude Messages API hands each independent lookup or check to a small subagent, a separate request with its own `messages` array, and gives each one only the context it needs. The handbook goes to the main agent that makes the decision. The Claude Cookbook's latency demo of November 2026 worked this way: only the Opus 5.5 orchestrator received the underwriting manual, while three Haiku 5.5 subagents saw the claim record and one question each, since they just looked up facts. Teams building on the Agent SDK or Claude Managed Agents have those products' own subagent support.